Windsor.ai for Social Media, a Claude marketplace connector, can publish to both LinkedIn Pages and Threads. On LinkedIn Pages it publishes text, link and image posts, and it uploads images. On Threads it publishes text and image posts and replies. As with its other changes, the listing says Claude asks the user to confirm each one before it runs.